**Two modes that need a fallback in a rollout script**

Rolling one reply mode out to many Slack channels through the beta Claude Tag API (Claude Enterprise only) can leave some channels with a `400`, because the requested mode isn't available in them. A channel that already stores the mode is exempt from that refusal. The check covers two values of `reply_mode`. One is `always_awake`, which might be unavailable in a channel. The other is `thread`, which might be unavailable to the channel or to the whole organization.